**Writing batch replies back to the right database rows**

*Five hundred product records, one Claude request each, all in one Message Batch from Ruby. How do I know which reply updates which record?*

Give every request a `custom_id` that identifies its record. That field sits next to `params` in each request passed to `client.messages.batches.create`, for example `custom_id: "request-1"`. The Claude Ruby SDK hands the same value back on each result as `entry.custom_id`.

Position won't help you: Message Batch results can arrive in any order, so the first entry you read may belong to any request. Index the results by ID instead:

```ruby
by_id = {}
client.messages.batches.results_streaming(batch.id).each do |entry|
  by_id[entry.custom_id] = entry.result
end

by_id["request-1"]
```